**Finding the draft in the telemetry**

An executive assistant reports that an invitation Claude prepared in Outlook listed the wrong room. The support engineer wants to see exactly what was drafted and starts asking her for screenshots.

If the company runs a custom OpenTelemetry collector for Claude for M365 (Claude Enterprise or direct-provider deployments), the tool inputs from Claude for Outlook are the place to look. They can include:

* drafted emails: the body, and any recipients and subject Claude sets;
* drafted meeting invitations, with title, attendees, time, location, and body;
* notes Claude saves to its scratchpad, which the add-in keeps on the user's device for later conversations. These notes can name other people and give their email addresses.

Where an administrator-managed settings document delivers the collector, tool inputs arrive only if the administrator selected that content category.